Oskar's script registers members of a language-learning site with Anthropic, then reports which details were saved by checking whether each key exists in the reply. The report claims an email hash was stored for everyone, though he never sent one.

The explanation is in how the Claude API's beta Create User Profile endpoint (`POST /v1/user_profiles`) answers. Its `external_user_details` object, which holds the platform's stated details about the customer, always lists every field. Anything the platform hasn't supplied is `null`, as in this excerpt:

```json
"external_user_details": {
  "country": "US",
  "email_hash": null,
  "name_hash": null,
  "reference_id": "user_12345"
}
```

Oskar should test each value for `null` instead of testing for the key. The whole object is absent under the legacy `user-profiles-2026-03-24` and `user-profiles-2026-08-18` beta headers.